`content_block_start` carries the entire `compaction` block, the signed conversation summary, when an on-demand compaction response from the Claude API is streamed. A `content_block_stop` event follows it, and the block produces no `content_block_delta` events at all. `ping` events may show up ahead of the two events or in the gap between them. On-demand compaction is in beta under the `compact-2026-09-04` header.

```text
content_block_start   (complete compaction block)
content_block_stop
```